**Claude Tag's access in Anthropic's CI on-call setup**

Claude Tag has its own service account in Anthropic's CI on-call setup, along with access to the tools an Anthropic CI engineer needs, such as Datadog or Grafana. An administrator set this up one time for the channel. Sachin Malhotra's August 18, 2026 article adds that Claude watches other relevant channels beyond the on-call one, channels that also have Claude Tag as a member. From them it gets additional context like service alerts, configuration changes or updates on PRs (pull requests).